# Retrospective: the EFS ticket that was closed too early

This example retrospective follows a platform team adopting Enterprise Frontier Safeguards (EFS), which is in beta on Amazon Bedrock.

**What happened.** The engineer on the ticket saw that Bedrock reported EFS as `enabled` and marked the work complete. A week later a colleague asked which Amazon S3 bucket the team had connected. The answer was none.

**Why the status misled us.** Bedrock can display `enabled` before a customer bucket is attached. During that gap, Bedrock keeps copies of prompts and responses in storage that AWS manages, and that arrangement isn't EFS. EFS goes live only when the organization connects its own S3 bucket, so the team had not been running EFS for that week.

**Contributing cause.** The engineer had looked for storage instructions in the other pages of Anthropic's EFS guide. Those pages describe the Claude Console, so they were the wrong reference for a Bedrock deployment.

**What we changed.**

1. The ticket's completion criterion now reads "our own S3 bucket is connected". The `enabled` status no longer closes it.
2. The ticket links to AWS's setup guide at https://docs.aws.amazon.com/bedrock/latest/userguide/anthropic-efs-enterprise-data-controls.html, which holds the steps for EFS on Bedrock.
3. The runbook names that same AWS guide as the reference for storage, keys, and Safety Cases, replacing links to the Console-oriented pages for all three topics.

**Resolution.** The team followed the AWS guide, connected its bucket, and closed the ticket on that date instead of the date the status first appeared.